Whichever model an agent uses, putting it on a cron schedule with Claude Managed Agents means using a beta feature called scheduled deployments. Developers can reach it on Claude Platform on AWS, on Claude Models on Google Cloud (Anthropic managed), and on the Claude API. Beta headers give access to features before they join the standard API, and the one required here is `managed-agents-2026-04-01`.